Keeping code blocks and simple headings while dropping most other Markdown takes more than a one-line request. For an engineering report, you might allow `inline code`, code blocks and ## or ### headings, discourage **bold** and *italics*, and accept lists only when a user explicitly requests a list or ranking or when discrete items are best shown that way. Rules at this granularity make up a detailed formatting prompt. Check the model first: Claude Sonnet 5.6 follows such rules very closely, and strictness can cost some models needed structure.